**Q: I figured the Claude Managed Agents event stream replays everything from the start of the session whenever I connect. So timing doesn't matter, right?**

Timing does matter, because there is no such replay on the stream. A session's SSE (server-sent events) stream delivers only events that occur after it opens; anything that happened earlier is not delivered on it. The pattern to follow in Managed Agents (beta) is called stream-first: open the stream, then send the user message. In the Java SDK:

```java
try (var stream = client.beta().sessions().events().streamStreaming(session.id())) {
    client.beta().sessions().events().send(session.id(), EventSendParams.builder()
        .addEvent(BetaManagedAgentsUserMessageEventParams.builder()
            .addTextContent("Summarize the repo README")
            .build())
        .build());

    for (var event : stream) {
        // handle each event
    }
}
```

Iterating the stream directly with a `for` loop needs Java SDK 3.3.0 or later.